# Five mistaken beliefs about linked billing failures

With linked billing (Claude Platform OAuth, in beta on the Claude API), an app's requests can be paid by a customer's linked Claude organization. These assumptions lead to wrong fixes.

**"A `200` on a streamed chat completion means it finished."** On `/v1/chat/completions`, a reply cut for `linked_organization_billing_unavailable` keeps its `200`. Its last `data:` line is an OpenAI error object with `error.code` set to `billing_error`, and `[DONE]` never follows.

**"Someone is charged for the partial text."** The cut reply costs neither you nor the customer anything. Only a step that had already finished, such as Claude's turn before a web search, is charged, and the customer pays for it.

**"The customer's default cap is the one that counts."** A cap set on your app's page under Linked platforms in the Claude Console replaces the default for all linked platforms. Until your app is live, no cap can exceed $50 USD, and a `linked_organization_spend_limit_reached` refusal at $50 USD lasts until the next month begins (UTC).

**"We can always pay ourselves."** Resending with `bill_to: "self"` fails for an organization that Anthropic has limited to billing customers. After 403 `linked_billing_required`, it has to send the request as one the customer pays for.

**"Relinking clears any 403."** For `user_profile_not_billable`, linking the same organization again helps only when you've turned off operator-only authentication, and it's the fix when you hold no refresh token or the refresh returns `invalid_grant`. It does nothing for a wrong credential, an ineligible organization, one without billing set up, or a cause visible only to Anthropic.